The Claude mobile apps are available for iOS and Android. The iOS app comes from the App Store and requires iOS 17.0 or later. The Android app comes from the Google Play Store and requires Android 8.0 Oreo or later. Claude for Education users sign in with the same university account that they use on the web version. The mobile apps also offer additional features, such as photo analysis and voice dictation.